Extra training, direct access to leadership and recognition that makes advocacy visible are what Anthropic recommends giving to certain employees during an AI rollout in life sciences. The recipients are found at every level, beyond the steering committee that leads the change. Some are respected managers with influence over peers, some are technical experts versed in both legacy systems and AI, some are energetic early adopters, and some are thoughtful skeptics who expose real risks by asking questions. Anthropic's Enterprise AI Transformation Guide for Life Sciences calls them AI implementation champions.